**Outbound allowlist for the self-hosted Agent Proxy VM**

The self-hosted Agent Proxy (public beta) relays traffic for Claude Code self-hosted runners, so an outbound allowlist on its VM has to cover every one of its outbound paths: the hosts and ports sessions call, DNS, OS update mirrors, any cloud services it uses, `claude.ai`, `downloads.claude.ai`, and the Anthropic API on port 443. The Anthropic API needs a direct route, so allow the API's inbound addresses. `claude.ai` and `downloads.claude.ai` install and update the proxy's Claude Code, and they call for a firewall that matches host names.